**The reviewer agent's ID in the road trip planner**

The reviewer agent in Anthropic's road trip planner quickstart is the Opus agent with a review-only prompt that the planner lists in its `multiagent` roster. The app never accepts the reviewer's agent ID. The reviewer's threads live inside the planner's Managed Agents sessions, and they are not addressable from the browser.